**Porting note: the identity token option in each Anthropic SDK**

Suppose a Python service on Azure Kubernetes Service (AKS) calls the Claude API with Entra Workload Identity, and sibling services in other languages need the same authentication. The Python client is built like this, where `fetch_entra_token_via_federation` is the service's own function returning a Microsoft Entra access token as a string:

```python
import os

import anthropic
from anthropic import WorkloadIdentityCredentials

client = anthropic.Anthropic(
    credentials=WorkloadIdentityCredentials(
        identity_token_provider=fetch_entra_token_via_federation,
        federation_rule_id=os.environ["ANTHROPIC_FEDERATION_RULE_ID"],
        organization_id=os.environ["ANTHROPIC_ORGANIZATION_ID"],
        service_account_id=os.environ["ANTHROPIC_SERVICE_ACCOUNT_ID"],
        workspace_id=os.environ.get("ANTHROPIC_WORKSPACE_ID"),
    ),
)
```

After construction, `client.messages.create(...)` works as usual. The part to translate is the option that supplies the Entra token:

| SDK language | Option |
|---|---|
| Python | `identity_token_provider` |
| TypeScript | `identityTokenProvider` |
| PHP | `identityProvider` |
| C# | `IdentityTokenProvider` |
| Go | `option.WithFederationTokenProvider()` |
| Java | `IdentityTokenConfig` |
| Rust | `.identity_token()` |

With that option set, the SDK performs the exchange at `POST /v1/oauth/token`, which turns the Entra token into an Anthropic access token, and it keeps that access token refreshed. In SDKs where the option takes a token provider, each refresh triggers a new call to the provider.

The Entra request does not have to be rewritten by hand in a service that already uses the Azure Identity client library. Such a service can obtain the token from `DefaultAzureCredential` with the scope `api://<APP_ID>/.default`, where `<APP_ID>` is the client ID of the app registration representing the Claude API audience, and supply it to the option above. The library handles the Entra exchange using `AZURE_FEDERATED_TOKEN_FILE`, `AZURE_CLIENT_ID`, and `AZURE_TENANT_ID`, the same environment variables that a manual request reads.